An HTTP 400 response when changing a Claude Tag Bundle's GitHub repositories through the Claude API can stem from where the Bundle is managed. Certain Bundles are managed in claude.ai, and an attempt to update such a Bundle's repository lists gets status 400. The call subject to this exception is the beta Update Bundle Repositories endpoint, which otherwise replaces a Bundle's write-access and read-only lists.